When the remote server or Claude Code file preinstalled on a Linux host for Claude Desktop SSH remote sessions shows a bad checksum, owner or mode, root should delete it and repeat the installation into `/usr/libexec/claude-desktop-ssh`. Replacement is needed because an account that opened the file for writing during the faulty period remains able to alter it. That access survives a fix made only with `chown` or `chmod`.